**Safety Questions and Answers for Code with Claude**

The answers below come from the Code of Conduct for the Code with Claude conference in San Francisco, London and Tokyo.

**Which number should I call in a life-threatening emergency in Tokyo?**
Japan has two numbers listed: 110 reaches the police, and 119 reaches ambulance and fire services.

**What about London and San Francisco?**
The number is 999 in the United Kingdom and 911 in the United States. Anyone who experiences or witnesses a life-threatening emergency should contact local authorities immediately.

**What should I do if I notice something dangerous, or someone looks distressed?**
Alert conference staff. Participants are expected to be mindful of their surroundings and fellow participants, and to tell staff about a dangerous situation or about distress, whether their own or someone else's.

**May I carry pepper spray or a stun gun?**
No. Stun guns, Tasers, mace, pepper spray and similar devices are prohibited items.

**Is a replica weapon allowed?**
No. The ban on weapons of any kind includes replicas. Firearms, devices designed to launch a projectile, explosives, fireworks and hazardous materials are prohibited as well.

**Are laser pointers or air horns permitted?**
Neither is. Laser pointers and laser-equipped devices are prohibited, and air horns and spray paint are the named examples of prohibited aerosol containers.

**Can I bring my own alcohol?**
Alcohol not purchased or served by the venue is prohibited, as are illegal substances and drug-related items.

**Must I follow venue personnel as well as conference staff?**
Yes. Participants are expected to comply with all requests from both groups. They are also expected to treat everyone with respect and consideration and to respect the intellectual property and confidentiality designations of sessions and materials.